**Q: Zoom Meeting SDK, React Native wrapper. Which init options aren't tied to iOS or Android?**

Three of them carry no platform label in the Wrapper API Reference that ships with the Zoom plugin, a partner-built Claude plugin in Anthropic's `knowledge-work-plugins` repository. They are `jwtToken`, a string, `domain`, also a string, and `enableLog`, a boolean. The reference declares them this way:

```ts
jwtToken?: string
domain?: string
enableLog?: boolean
```

The `?` after each name marks the field as optional, so none of the three is listed as mandatory in the init config. The other four init fields in that reference do have a platform noted beside them: `logSize` is marked Android, and `bundleResPath`, `appGroupId` and `replaykitBundleIdentifier` are marked iOS.